**How to pass an input file to a self-hosted Managed Agents session (Python SDK)**

Use this procedure with Claude Managed Agents (beta) when each session runs in its own self-hosted sandbox and you claim work with `ant beta:worker poll --on-work`. The `--on-work` handler is your script, which receives each claimed work item as JSON on standard input and launches the sandbox.

**Step 1: Attach a file reference when you create the session.** With the Python SDK, supply a `metadata` dictionary alongside the agent and environment IDs. Here `client` is your Anthropic client, and `agent` and `environment` are objects that you already have.

```python
session = client.beta.sessions.create(
    agent=agent.id,
    environment_id=environment.id,
    metadata={"input_file": "s3://my-bucket/data.csv"},
)
```

The value is a pointer to the file. Nothing is transferred at this point, and the download in step 3 is your own code.

**Step 2: Fetch the session from the handler.** Take the session ID from the claimed work item and make this request:

```
GET /v1/sessions/{session_id}
```

Read `metadata` from the retrieved session. For the session above, the `input_file` key gives you `s3://my-bucket/data.csv`.

**Step 3: Put the file in the working directory.** Download the object with whatever storage tooling you use, and place it in the directory where the agent works. Finish this before any tool runs.

Taken together, the flow is to write references into `metadata`, retrieve the session to read them back, and stage the content early. The same three steps apply when the reference is a commit SHA: the handler reads the SHA and places that revision in the working directory.